**The `plugins` option in the Claude Agent SDK**

`plugins` is the option that tells the Claude Agent SDK which Claude Code plugins to load. It holds a list of entries, each with a `type` and a local file system `path`. The `type` must be `"local"`, since the SDK accepts no other value. Several plugins from different locations can be listed together, as in this TypeScript fragment:

```typescript
plugins: [
  { type: "local", path: "./my-plugin" },
  { type: "local", path: "/absolute/path/to/another-plugin" }
]
```